Teachers using a lesson-planning assistant can type a preference into a settings box, such as "keep the list of units already covered." The developer passes it along as summary guidance and assumes it is appended to the standard wording.

It is not appended. In on-demand compaction on the Claude API (beta `compact-2026-09-04`, `"compaction": {"type": "summarize"}`), custom `instructions` replace the server's summarization prompt whole. The custom text therefore has to ask for text only and no tool call itself. A complete version might read: "Summarize this conversation. Keep the list of units already covered. Reply with text only and do not call any tool."

This matters because a summarization call that ends with `stop_reason` `tool_use` produces no `compaction` block. An empty settings box causes no such problem: a blank `instructions` value counts as absent, so the server's prompt is used.